Any character at all can turn up inside a string of a Claude API JSON response. That property rules out regex parsing in shell scripts: a `grep` or `sed` pattern fails once the text holds a quotation mark, an escape sequence or several lines. A script that asks Claude for a poem or a code snippet can easily receive all three. The tool to pipe the response into is `jq`. Here it reads the output token count from a Messages API reply captured earlier in `$response`:

```bash
echo "$response" | jq -r '.usage.output_tokens'
```